`result` is the field of `span.outcome_evaluation_end` that states how an evaluation ended in Claude Managed Agents (beta). The event belongs to outcomes, tasks that a separate grader scores against a rubric. The field holds one of five strings: `satisfied`, `needs_revision`, `max_iterations_reached`, `failed` or `interrupted`. Only `needs_revision` starts another iteration, and the remaining four are terminal for that outcome.